A real-estate listings company is porting its description writer from Python to several other services, and the credential argument names copied from Python don't carry over. The beta Claude Platform on AWS client names these options differently in each SDK:

| SDK | API key | Access key | Secret key | Profile |
| --- | --- | --- | --- | --- |
| Python | `api_key` | `aws_access_key` | `aws_secret_key` | `aws_profile` |
| TypeScript, PHP | `apiKey` | `awsAccessKey` | `awsSecretAccessKey` | `awsProfile` |
| Go | `APIKey` | `AWSAccessKey` | `AWSSecretAccessKey` | `AWSProfile` |
| Java | `.apiKey()` | `.awsAccessKey()` | `.awsSecretAccessKey()` | `.awsProfile()` |
| C# | `AwsClientOptions.ApiKey` | `AwsClientOptions.AwsAccessKey` | `AwsClientOptions.AwsSecretAccessKey` | `AwsClientOptions.AwsProfile` |
| Rust | `Auth::ApiKey` | `Auth::provider()` | `aws_credential_types::Credentials` | `Auth::Profile` |

The secret key is the easiest to get wrong. In Ruby, Python's `aws_secret_key` becomes `aws_secret_access_key`. Rust handles the key pair through `Auth::provider()` with `aws_credential_types::Credentials`.

An API key travels in an `Authorization: Bearer` header. The key pair and the named profile both sign requests with AWS SigV4.